**Deciding whether to approve a new vendor**

An operations team that has to say yes or no to a vendor, and spell out what must be fixed, can hand the first pass to Claude. Given the vendor's paperwork and the company's risk framework, Claude scores one against the other and returns a go/no-go recommendation along with required mitigations. This workflow is the vendor risk review use case for Claude Cowork, and it is estimated to take around 10 minutes.